Rafael has joined a weekend hackathon where the organizers handed repository write access to dozens of participants he has never met. He would like Claude to keep his pull request healthy from his laptop while he sleeps.

The Claude Code feature he has in mind is the watch that `/ship` and `/steward` start: Claude keeps checking the pull request from his session, works on failing checks, conflicts, and comments, and pushes fixes. This repository is the wrong place for it. A watch should run only where he trusts everyone who can merge to the base branch or push to his branch, because any of those people can run programs on his computer with his credentials.

Before starting a watch anywhere, Rafael checks who holds those two kinds of access. At the hackathon he settles for `/code-review`, which gives a review alone.